**The Whiteboard endpoint inventory in the Zoom plugin**

The Zoom plugin is a partner-built Claude plugin in Anthropic's knowledge-work-plugins GitHub repository, made for planning, building and debugging Zoom integrations. Its rest-api skill carries a Zoom Whiteboard API reference at `skills/rest-api/references/whiteboard.md`. The file is an endpoint inventory: a list of HTTP methods and paths, each with a summary and an operation ID. Its methods and paths are generated from the `paths` object of the official Zoom API Hub OpenAPI document at https://developers.zoom.us/api-hub/whiteboard/methods/endpoints.json.

According to the reference, the base URL is `https://api.zoom.us/v2`, and the API has 32 endpoint operations spread across 21 path templates. Operations outnumber templates because one path can accept several methods. The operations are grouped under 8 tags:

| Tag | Operations |
|---|---|
| Archiving | 3 |
| Collaborator | 4 |
| Document | 5 |
| Export | 3 |
| File | 2 |
| Import | 2 |
| Project | 12 |
| Settings | 1 |

The smallest tag shows what an entry looks like. Settings holds a single operation, `PATCH /whiteboards/{whiteboardId}/share_setting`, whose operation ID is `UpdateAWhiteboardShareSetting` and which updates a whiteboard's share setting.

Two notes set the limits of the file. First, scope names are defined per operation and are frequently granular, so the reference tells developers to check the API Hub operation page for the exact scopes before implementation. Second, the file is meant for endpoint discovery and inventory. The skill's `../examples/` folder serves a different purpose: it shows orchestration patterns and should not be treated as the canonical source of path names.